**The example `/auth` route handler for Zoom Apps**

The `/auth` route handler in the Zoom plugin's Zoom Apps SDK OAuth reference handles Zoom's redirect in web-based OAuth. It compares the returned `state` with `req.session.state` as CSRF protection and answers HTTP 403 "Invalid state" when they differ:

```javascript
const { code, state } = req.query;
if (state !== req.session.state) {
  return res.status(403).send('Invalid state');
}
```

Credentials come from the environment variables `ZOOM_APP_CLIENT_ID`, `ZOOM_APP_CLIENT_SECRET` and `ZOOM_APP_REDIRECT_URI`. After the token exchange, the handler records the expiry:

```javascript
req.session.tokens = { access_token, refresh_token, expires_at: Date.now() + expires_in * 1000 };
```